**Which fields does the TRES validation skill request for wallet balances, and is there a gotcha in the response?**

The `tres-asset-balance-validation` skill in the TRES Finance plugin for Claude Code fetches wallets and balances with this TRES GraphQL query:

```graphql
query {
  internalAccount {
    results {
      id
      name
      identifier
      isExchange
      platforms
      balances {
        amount
        asset {
          symbol
          contract { identifier }
        }
        fiatValue { value unitPrice fiatCurrency }
      }
    }
  }
}
```

Each wallet comes back with its ID, name, identifier, exchange flag and platforms, and each balance carries an amount, an asset and a fiat value. The gotcha is `amount`: it is returned as a string, not a number, so the skill says to always convert it with `float()` before doing arithmetic. Positions are deliberately left out of this query.